While porting her MCP server to the 2026-07-28 revision of the Model Context Protocol, Yuki kept the old design: remember one log level for the whole session and send messages whenever something happens. She wonders why a modern client never tells her server the session's level.

In modern MCP, meaning the 2026-07-28 revision, `logging/setLevel` is gone. The client opts into logs per request by stamping `_meta["io.modelcontextprotocol/logLevel"]` on each outgoing request.

Two rules follow for Yuki's server. It MUST NOT emit `notifications/message` for a request that did not opt in, so it has to check each request for that key. Logs emitted while handling a request ride that request's SSE response stream.

She can test this in the MCP Inspector with Protocol Era set to `modern`. The Logs tab then offers a **Log Level per Request** control that applies the stamp.